`from anthropic.lib.environments import EnvironmentWorker` brings the self-hosted worker class into a Python program that uses the Anthropic SDK.

```python
from anthropic.lib.environments import EnvironmentWorker
```

The class serves Claude Managed Agents environments with `config.type: "self_hosted"`, where tools run in a container you control. It wraps the loop of poll, dispatch and tool execution. Its `.run()` method is the always-on form of that loop and continues until it is cancelled.